Passing a user-configured value to a Claude Code plugin command depends on the kind of command. Hooks get it through exec form (an `args` array) or through `$CLAUDE_PLUGIN_OPTION_<KEY>`. Monitors and an MCP `headersHelper` read it inside their script, taking it from a config file or the server's `env` block. These routes replace writing `${user_config.*}` into a shell-form command, which Claude Code 2.1.207 began rejecting to fix a shell-injection problem.